An operations manager at a small investment firm uses Claude every day and wants to know whether the platform that holds the firm's fund and ownership records can be connected to it. She finds the answer on the Claude marketplace, where Carta has a listing at claude.com/marketplace/plugins/carta. The listing describes Carta as "the connected ERP and legal platform for private capital." ERP stands for enterprise resource planning, meaning software that keeps an organization's core business records together.

To set it up, she uses the "Add to Claude" button on the listing, which opens in a new tab. According to the listing, the integration serves three groups: Carta's cap table customers, investors, and Carta Law clients. Her firm falls in the investor group, for which the listing names investment metrics, fund performance, accounting data and company financials.